Reading a document, writing one, or moving one to a different place within a legal matter can all be done from Claude when the matter is kept in LawY. These operations are handled by the LawY MCP server, which users reach through the LawY plugin listed in the Claude marketplace.